**How each delivery route for managed settings is labeled in telemetry**

Policy delivered to Claude Code by a server or a gateway is labeled `"remote"`, while managed settings files and drop-ins share the label `"file"`. MDM or OS-level policy shows up as `"plist"` or `"hklm"`, and settings supplied by an embedding host show up as `"parent"`. The Windows HKCU registry value is labeled `"hkcu"` in cases where Claude Code selects it. These labels are the entries of `managed_settings.sources`, an attribute of the `claude_code.managed_settings_resolved` OpenTelemetry event that Claude Code v2.1.274 and later send.